Ashby connects Claude to live recruiting data through what its Claude marketplace listing calls "secure user-level OAuth". OAuth is a standard for authorizing access, and here it is applied at the level of the individual user. The listing also says that the user's existing permissions are respected by every request and action, and that the data stays protected.